A sysadmin at an events company has a terminal open and wants concrete commands to confirm that his server is receiving Zoom's notifications properly.

The Zoom plugin's webhooks runbook, in Anthropic's knowledge-work-plugins repository, provides these:

```bash
curl -sS -i "https://your-domain.example/webhook"

pm2 logs your-service --lines 100

curl -sS -i "https://your-domain.example/health"
```

The first command checks reachability, with his own webhook route substituted. The second shows service logs and is run while sending test events; it should be replaced with the equivalent for his runtime, whether pm2, docker or systemd. The third is a basic health check, used if such an endpoint is available.

According to the runbook, the expected result has three parts: the endpoint is reachable over HTTPS, events appear once, and responses are consistently 2xx.